**We've used Apify for years and most of our work involves datasets. What does the Apify plugin for Claude offer for those?**

The Apify plugin's listing in the Claude marketplace shows four dataset tools, all beginning with `get-dataset`:

- `get-dataset`
- `get-dataset-items`
- `get-dataset-list`
- `get-dataset-schema`

Going by their names, they cover a dataset itself, the items in it, a list of datasets and a dataset's schema. They are separate from the Apify plugin's key-value store tools, which have their own names starting with `get-key-value-store`.